`enabledPlugins` is the Claude Code setting that turns individual plugins on or off. Its value is an object that maps `plugin-name@marketplace-name` to a Boolean. The key is unset by default and can go in user, project, local, or managed settings. This `settings.json` enables a plugin from the `team-tools` marketplace and disables one from `personal`:

```json
{
  "enabledPlugins": {
    "code-formatter@team-tools": true,
    "experimental-features@personal": false
  }
}
```